Long debugging chats in a circuit-design helper sometimes pass through code that shortens old simulator output. Before moving to Claude Sonnet 5.5, its developer wants a single HTTP call showing whether the model would lose earlier reasoning in such a chat.

The tool for this is a preserved-thinking measurement request. Preserved thinking binds each `thinking` block to the system prompt, tools and messages before it, and a beta header plus one field asks the Claude API to drop mismatched blocks and report them:

```http
POST /v1/messages
anthropic-beta: thinking-binding-controls-2026-08-01

{"model": "<the target model>", "max_tokens": 4096,
 "thinking": {"type": "adaptive", "block_binding": {"prefix_mismatch_behavior": "drop_block"}},
 "system": ..., "tools": [...],
 "messages": [ ...the full history with thinking blocks replayed verbatim... ]}
```

The `messages` array holds the complete history, and its thinking blocks go back untouched. `system` and `tools` match what production sends. Dropped blocks are listed in the response's `input_transformations` array.